**Agent SDK v0.3.290 (TypeScript) and v0.2.164 (Python)**

TypeScript Agent SDK v0.3.290 and Python Agent SDK v0.2.164 are the first versions of each Claude Agent SDK package to bundle Claude Code v2.1.290 or later. That matters for partial message streaming: from these versions, a stream cut off in the middle of a message still delivers the message's `message_stop` event before the turn ends. With an older SDK, a cut stream could end the turn without that event.